**Q: Decoded an assertion from Claude Managed Agents and the header type isn't plain `JWT`. Bug?**

That header is correct. The assertion is a workload authorization grant (beta, available by request): a short-lived JSON Web Token that names the agent and the organization it belongs to. Its format is based on the Workload Authorization Grant draft specification, and its `typ` header is `oauth-wag+jwt`. A decoded header looks like this:

```json
{
  "alg": "ES256",
  "typ": "oauth-wag+jwt",
  "kid": "key-..."
}
```

Your authorization server must confirm that `typ` equals `oauth-wag+jwt` before it issues an access token. A grant with any other value fails the type check, and your server returns a standard OAuth error such as `invalid_grant`.